**The effort property's type says `ApiEnum<string, Effort>`. Now what?**

*Hovering over `OutputConfig.Effort` in the Claude C# SDK reveals a generic type with two arguments, while my method has a bare `Effort` parameter. Cast, constructor, or string conversion?*

None of those is needed. `ApiEnum<string, Effort>` defines an implicit conversion from the `Effort` enum, so C# accepts the enum value in a plain assignment and performs the conversion itself:

```csharp
OutputConfig = new OutputConfig { Effort = Effort.High },
```

A parameter of type `Effort` works the same way as the literal member, so `Effort = level` compiles when `level` is declared as `Effort`. This holds for `Effort.Low`, `Effort.Medium`, `Effort.High` and `Effort.Max` alike. Keep the assignment inside `OutputConfig`, because effort is not a top-level property of `MessageCreateParams`.